Locating a hot spot in production and explaining why that code is slow are separate tasks, and Anthropic assigns them to different tools. The locating falls to traditional profilers such as Datadog or Chrome DevTools, which show where an application's time goes. Explanations and concrete optimization suggestions come from AI tools like Claude. The best results come from combining the two approaches, according to the October 6, 2025 article "Optimize code performance quickly."